**Our developers use personal keys. Can I auto-email the key's owner when one of their messages shows up in a Safety Case?**

Only when the address is present, so build a fallback. On Claude Platform, the beta Safety Cases API records a message sent with a personal key or a user's sign-in as a `user_actor`:

```json
{
  "type": "user_actor",
  "user_id": "user_01JkWm4Rt7YpXc2NvBq9sZdH",
  "email_address": "user@example.com"
}
```

In an organization with no parent organization, `email_address` is always `null`. Other organizations can also receive `null`. The account's `user_id` is the other identifier on this actor. Keep in mind that a `user_actor` names the account, which isn't necessarily the person who wrote the flagged prompt.